**`cannot clone: Operation not permitted` from rootless Podman in Claude Code**

`cannot clone: Operation not permitted` is the error that rootless Podman can print inside a Claude Code sandboxed command on Linux or WSL2. To fix it, add a pattern for only the Podman commands you need to `sandbox.excludedCommands`, the list of patterns for commands allowed to run outside the Bash sandbox. An example list value:

```json
["podman build *"]
```

Commands that match can then run unsandboxed, with the same access to files and hosts that you have, which is the reason to keep the pattern narrow.